**Q: I added a `modelOverrides` entry in my Claude Code settings and nothing changed. I made up a short key for the model, and for another one I dropped the date off the end. Does that matter?**

It matters for both. `modelOverrides` maps Anthropic model IDs to provider-specific IDs, and its keys must be Anthropic model IDs exactly as Anthropic's Models overview lists them, for example `claude-opus-4-7` or `claude-sonnet-4-6`. If a model's ID is dated, the key must include the date suffix just as it appears in that overview. Claude Code ignores unknown keys, so your invented key has no effect. Copy both IDs from the Models overview and try again.